Someone who contributes original work to Anthropic's Claude for Legal project decides personally whether to support that work afterward. Support can be offered at no cost, offered for a fee, or withheld altogether, and none is expected beyond what the contributor wishes to give. The wording is: "You may provide support for free, for a fee, or not at all." This term comes from section 6, Support and Warranties, of the project's Individual Contributor License Agreement v2.2, found in the file CLA.md of the anthropics/claude-for-legal repository on GitHub.